# Test plan: picking an effort level to replace `budget_tokens` on Claude Sonnet 5.6

**Background.** A Python service on Claude Sonnet 4.6 sends `max_tokens=16000` with `thinking={"type": "enabled", "budget_tokens": 10000}` and logs the thinking text. On Claude Sonnet 5.6 the budget gives way to adaptive thinking, where the model determines how much to think, plus an effort level. No fixed mapping turns 10,000 tokens into a level, so the choice comes from testing two or three levels, with `medium` first.

**Harness.**

```python
for effort in ["medium", "high", "low"]:
    response = client.messages.create(
        model="claude-sonnet-5-6",
        max_tokens=16000,
        thinking={"type": "adaptive", "display": "summarized"},
        output_config={"effort": effort},
        messages=[{"role": "user", "content": "..."}],
    )
```

`"xhigh"` and `"max"` are also valid and can replace an entry in the list.

**Why `display` is set.** Without it, Claude Sonnet 5.6 returns `thinking` blocks that hold a signature and no text, so the log would lose both the reasoning and the progress updates written between tool calls. The field is named `display_` in Ruby and `Display` in C# and Go, and it offers two ways to get text:

- `"summarized"` returns summaries of the reasoning together with the progress updates. Claude Sonnet 4.6, Sonnet 4.5, Sonnet 4 and Haiku 4.5 use it by default, which explains why the old service never had to request it.
- `"updates"` returns a summary of each progress update and nothing more. It works only with the `thinking-display-updates-2026-08-18` beta header.

This plan uses `"summarized"` because reviewers want to read the reasoning.

**Recording results.** For each level, write out the `text` blocks and the non-empty `thinking` blocks in their order of arrival, then compare the answers side by side. Progress updates can also be requested in the prompt.